Context windows fall into two bands in the Claude platform's beta organization Analytics API, with 200k as the boundary between them. The first band is written `"0-200k"`, and the second, which runs up to 1M, is written `"200k-1M"`. No third band is defined. The type that holds one of these two strings is called `BetaAnalyticsContextWindow`.